**Q: Building a review dashboard on the Safety Cases API. Can I count on every flagged message response containing both the text and the model name?**

Neither field is guaranteed. When Anthropic can't return the text of a flagged message, the read comes back with `details.content` set to `null`, and `details.model` can be `null` too. Your dashboard should accept a missing value in both fields. It can also show `details.content_unavailable_reason.type`, which says why the text is absent.

For these messages, the investigation moves to your own logs. Log message IDs in your application, so that a reviewer who sees an empty `details.content` can look the message up in your records.